The platform group at Kwame's game studio built an approved virtual machine image for Claude Code work. Kwame now needs to make sure engineers use that image instead of installing Claude Code on their own workstations, and he is looking for a switch inside Claude Code that does this.

For custom containers and VMs, enforcement comes from the organization's own tooling and has two parts. First, Kwame distributes Claude Code through the approved image, whether that is a VM image or a Docker or OCI container image. Second, he uses the studio's device management or software allowlisting tools to prevent installation outside it. Claude Code itself enforces only one sandboxing approach, the built-in Bash sandbox, whose `sandbox` settings keys are delivered through managed settings.